**A federation rule that covers future workspaces**

An Anthropic federation rule, which lets an external OIDC identity be exchanged for an Anthropic access token, can cover a whole organization: the workspaces that exist now and those created later. On such a rule the `workspace_ids` list may still contain entries, but token exchange pays no attention to them. The setting responsible is `applies_to_all_workspaces` with the value true, visible in Terraform through the `anthropic_federation_rule` data source.

```hcl
data.anthropic_federation_rule.example.applies_to_all_workspaces
```